Mixed code is common in a school-bus routing app: some coroutines call Claude through an async client, others through a sync one. For the upgrade to 1.x of the `anthropic` Python SDK, a developer proposes adding `await` to every body read found inside an `async def`.

That rule gives wrong results, because the enclosing function alone does not settle whether a `.with_raw_response` result needs awaited reads. Two signals do. One is the client that owns the accessor: `AsyncAnthropic` or another `Async*` platform client returns `AsyncAPIResponse`. The other is an `await` on the `.with_raw_response...(...)` call itself.

```python
async def plan_route():
    a = await async_client.messages.with_raw_response.create(...)
    first = await a.parse()   # async client: awaited

    b = sync_client.messages.with_raw_response.create(...)
    second = b.parse()        # sync client: not awaited
```